An engineer at a fitness app company had Claude Code on her laptop write release notes into the team's claude.ai project. The write showed up on the company's screening server, which surprised the developer who maintains it, since he believed Claude Code was out of scope.

Both observations fit how file checks work. File checks are an Inference hooks feature, in beta for Claude Enterprise, that lets an organization's AI security server allow or deny claude.ai uploads. Claude Code and Cowork, as products, aren't checked or aren't always checked. Project documents are covered, though, when a member saves them, or when Claude Code or Cowork on a member's computer writes them while signed in with the member's account.

His rules should expect project documents from these tools. The new version of projects is a separate gap: it isn't checked, or isn't always checked.